Whose identity does this agent act under? Hana, a cloud engineer, has been tracking the answer by hand in a spreadsheet. The agent object in Claude Managed Agents already reports it. When `POST /v1/agents` on the Claude API (beta, header `anthropic-beta: managed-agents-2026-04-01`) returns an agent, its `execution_identity` field gives the execution principal, meaning the identity used for that agent's runs.

The field is always present, so her script should branch on `type` instead of testing whether it exists. An AWS IAM role comes back with the role's ARN:

```json
{"type": "aws_role", "role_arn": "<the role's ARN>"}
```

When runs carry no customer-named principal, the value is the Anthropic-managed service account:

```json
{"type": "service_account"}
```

That second shape has no `role_arn`, so Hana reads the ARN only for `aws_role`.